**Letting an agent look things up in memory without changing it**

*First week with Claude Managed Agents. My agent runs in a sandbox on our own server and should check a memory store of product FAQs. I don't want it rewriting the answers. Is there a setting?*

Yes. Attach that store to the session with `access: "read_only"`. In a self-hosted sandbox (beta), your worker is the process that downloads each store into a directory and syncs it. For a read-only store, the worker never uploads anything from that directory, and the agent's `write` and `edit` tools refuse to change files inside it.

That protects the store, not the disk. `bash`, and any custom tool or MCP server you serve from the sandbox, can still modify the local copies. Those modifications stay local.